A real-estate listing tool has helper agents gather details on different neighborhoods, while a lead agent writes the final overview. The developer wants an expandable panel showing what each helper handed back, but so far displays only the finished overview.

Claude Managed Agents (beta) exposes those hand-backs as `agent.thread_message_received` events. Each agent in a multiagent session has its own thread, and this event means a message from another thread has arrived on the thread whose stream carries it. The sender is identified by `from_session_thread_id` and `from_agent_name`, and the message is in `content`. On the session-level stream, which is the coordinator's primary thread, it marks an agent sending the coordinator a report or a question. The panel can file each `content` under its `from_agent_name`, and should allow for the message being a question instead of assuming that every one is a finished report.